**Ruby client worked earlier, now every call is a 401**

*I signed in with `ant auth login`, and my script using `Anthropic::Client.new` talked to the Claude API fine. I changed nothing, came back later, and it's all 401s. Surely the SDK refreshes the token itself?*

It doesn't, through at least version 2.22.0 of the `anthropic` Ruby gem. The gem reads the sign-in that `ant auth login` created, but it never renews it. When the token's expiry passes, calls start failing with a 401 even though your code is unchanged.

To confirm, look at the sign-in with the `ant` command-line tool:

```bash
ant auth status
```

Compare the `expires` time in that output with the current time. If it is in the past, that explains the 401s. Running `ant models list` renews the sign-in.